**I'm new to this. I figured the commerce-agents merchant agent would remember useful things it reads, like a complaint in a review or a sales number. Doesn't it?**

No, those are exactly what it leaves out. In the reference merchant agent of Anthropic's anthropics/commerce-agents repository, the prompt that extracts memories lives in `merchant_agent/memory.py`. That prompt admits one kind of material: what the operator stated about running the operation. It excludes anything drawn from listings, reviews, buyer messages or metrics, and it also excludes anything about an identifiable customer. A review complaint and a sales figure both fall on the excluded side, while something the operator says about how they run the store is eligible.